**Briefing: The Recommendation and Back Matter of an Initiation Report**

*Subject:* the closing parts of the report template in the initiating-coverage skill, from the equity-research plugin in Anthropic's anthropics/financial-services GitHub repository. An initiation report is the document with which a research firm begins covering a company.

*The last valuation block.* The valuation analysis finishes with "Price Target & Recommendation". It states the current price with its date, the price target, and the upside or downside as a percentage. The rating is BUY, HOLD or SELL over a 12-month time horizon. Three catalysts are listed, one near-term, one medium-term and one long-term, and each comes with a timeframe.

*Appendices.* Pages 35 and beyond hold appendices and disclosures. The four appendices are lettered:

- Appendix A, Detailed Financial Model, is a reference to the Excel model.
- Appendix B, Management Bios, carries extended biographies if the main text does not include them.
- Appendix C, Product Detail, adds product information if needed.
- Appendix D, Industry Data Sources, lists what the industry analysis drew on.

*Disclosures.* Five items appear under "Required Disclosures": analyst certification, important disclosures, company-specific disclosures, legal entity disclosures and other regulatory disclosures.

*Review responsibility.* According to the repository's README, nothing in it constitutes investment, legal, tax or accounting advice. The agents draft analyst work product for review by a qualified professional and do not make investment recommendations. Users are responsible for verifying outputs and for complying with the laws and regulations that apply to their firm.